A landscaping company's office manager agreed to have a report repeat every month and was told it was saved. The first Monday came and went with nothing in sight, and he wants to know what happened.

According to its own chain-seams guide, Anthropic's Small Business plugin has no scheduler. Nine of its skills offer to make something recurring, and the `/report-pack` command confirms it out loud with "Saved. This runs the first Monday of each month." Yet nothing runs. No skill defines a scheduler, and no runtime primitive for one is named. Writing a word such as "weekly" into a report definition stores a string, and a stored string does not wake anything up on a Monday.

The manager missed nothing. The definition of his report was stored, but the cadence in it was only text, so no run was ever triggered.